**Listing cloud-hosted Cowork sessions across organizations**

To see which Cowork sessions run in Anthropic-managed cloud environments, a caller of Anthropic's Compliance API makes a single kind of request. The results span the organizations that the caller's key is permitted to read, so the key's access sets the reach of the list. The API names such sessions "remote sessions", and the operation that lists them is a GET request to this path:

```
GET /v1/compliance/apps/sessions/remote
```